A policy researcher's first attempt at mapping legislation produced a cluttered graph full of passing mentions, sentence-long edge labels and links pointing at things never listed. The extraction prompt in the Claude Cookbook guide "Knowledge graph construction with Claude", run on `claude-haiku-5-5` in Python, includes a rule for each problem. It wraps the text in `<document>` tags and gives these guidelines, among others:

```text
Extract a knowledge graph from the document below.
<document>
{text}
</document>
Guidelines:
- Extract only entities that are central to what this document is about — skip incidental mentions.
- Predicates should be short verb phrases ("commanded", "launched from", "part of").
- Every relation must connect two entities you extracted.
```

A predicate is the label on an edge between two entities. She can adapt these lines to ask for central entities, compact labels and fully connected relations.